**How do I send only approved customers' traffic with ZDR on a cloud platform?**

*Question:* On the Claude API we separate approved and unapproved end customers by workspace. How broad is zero data retention on Bedrock, Google Cloud or Foundry, and how should we route there?

*Answer:* It can be broad. On Claude Models on Google Cloud (Google managed), Amazon Bedrock and Microsoft Foundry, zero data retention (ZDR) can apply to the whole account, project, or subscription. Because of that scope, ask your account team how to send traffic for the end customers whose ZDR applications Anthropic approved. Get in touch before accepting the Platform Zero Data Retention terms, since the team might need to set up access first. On Google Cloud, leave ZDR off the project serving unapproved end customers.